`long_prompt` is a block that goes inside a `pricing.overrides` row in a Claude apps gateway's `gateway.yaml`. Adding it to the row for Haiku 5.5 sets that model's long-prompt rates for the spend meter. The block contains `above_prompt_tokens: 100000` along with `input`, `output`, `cache_read`, `cache_write_5m`, and `cache_write_1h`. It requires Claude Code v2.1.334 or later.